**Config for a Q&A agent that sometimes has heavy reading?**

*Users ask my Claude Managed Agents bot one thing at a time, but some answers depend on a couple dozen manuals. Python SDK. What should `multiagent` look like?*

Let the agent delegate the reading to copies of itself, with workflows off. In Claude Managed Agents (beta), that is a roster (the list of subagents) whose only entry is `{"type": "self"}`, passed to `client.beta.agents.create`:

```python
multiagent={"type": "multiagent_20261001",
            "subagents": {"type": "enabled", "predefined_agents": [{"type": "self"}]},
            "workflows": {"type": "disabled"}},
```

Also leave out of the `system` prompt any sentence about when to start a workflow run, the mechanism for work with many pieces. Only a question that spans hundreds of documents keeps workflows on. The copies are there to read sources, and they shouldn't re-solve or grade the answer.